**Why Section 2 wins the merged ranking**

Suppose BM25 keyword search returns sections 6, 2, 7 while vector search returns sections 2, 7, 6. Section 2 did well in both lists and finishes first with 1/(1+1) + 1/(1+2) = 0.833. Section 6 had mixed results and comes second with 1/(1+3) + 1/(1+1) = 0.75. Section 7 is last with 1/(1+2) + 1/(1+3) = 0.583. Each term is 1/(k + rank), with k set to 1 rather than the typical 60 to make the results clearer. The method is Reciprocal Rank Fusion, from Claude Academy's course on Claude with Google Cloud's Vertex AI.